Devon builds mobile games and lets an AI assistant run build scripts on his laptop. Some of those scripts call other scripts that he has never read, and he wants a real barrier around what shell commands can touch on disk and reach over the network, something firmer than a yes-or-no question.

The feature he needs is Claude Code's sandboxed Bash tool. It runs Bash commands with two kinds of isolation: filesystem isolation and network isolation. He configures it from inside a session with this command:

```
/sandbox
```

The difference from a permission prompt matters. In Manual mode, the working directory boundary is only a prompt, and once Devon approves a Bash command, it can write anywhere his user account can. Turning on sandboxing is how Claude Code restricts Bash commands at the operating system level.